**Q: Which tools does Claude Code use for its task list? I see both `TodoWrite` and `TaskCreate` mentioned. Do they run side by side?**

They don't run together, since one replaces the other. Claude Code's task-tracking tools come in two forms. The first is the set of four Task tools: `TaskCreate`, `TaskGet`, `TaskUpdate`, and `TaskList`. The second is `TodoWrite`, which takes the place of the Task tools when you set `CLAUDE_CODE_ENABLE_TASKS=0`.

Whether a session has task tracking at all is a separate question. Claude Code provides these tools by default on Opus 4.7, Sonnet 4.6, Haiku 4.5, or an earlier model, and in background or cloud sessions on any model. In other cases they're off until you opt in.